**`--system-prompt`, `--mcp-config` and `--settings` in Claude Code**

These three Claude Code flags state a run's inputs explicitly: `--system-prompt` supplies the system prompt, `--mcp-config` supplies the MCP configuration for external tools, and `--settings` supplies settings. They are examples of the flags suited to non-interactive usage, such as `claude -p` or the TypeScript and Python SDKs. In those cases it is usually better to pass them than to rely on the default search for local `CLAUDE.md` files, settings and MCPs.